Under the beta `fallbacks` parameter, the Claude API bills the decline and the rescue by separate rules. A decline that comes mid-stream, after output has begun, is charged at normal rates. The rescue, meaning the re-run of the same request on the fallback model, is charged at the fallback model's own rates. Cache repricing for the rescue is applied automatically. Neither rule describes a decline that happens before any output; Anthropic's docs treat that case under the heading "How refusals are billed".